**The name `AnthropicLimitedAccess` sounds like a cut-down version of the inference policy on Claude Platform on AWS. Is it the safer, smaller choice?**

It is the larger of the two. `AnthropicLimitedAccess` includes every action in `AnthropicInferenceAccess` and then adds all Claude Managed Agents actions: agents, sessions, environments, vaults, memory stores, webhooks and self-hosted environment work. It also grants `AssumeConsole`, the action for opening the Claude Console, though only under a condition.

Attach it when a principal must run inference and also use every Claude Managed Agents action. A principal that only calls models should get `AnthropicInferenceAccess`, the narrowest managed policy sufficient for inference. Both policies carry the `Get*` and `List*` read wildcards and apply to `Resource: "*"`.